Once `docker compose up -d` has started your tunnel stack, the end-to-end check is a call that originates on Anthropic's side and reaches one of your upstream MCP servers, meaning a server listed under the proxy's `routes`. MCP tunnels on Claude Platform (research preview) let you attach such a server to the Messages API or to a Managed Agent. If the Docker Compose deployment includes the sample MCP server, point the call at `https://echo.<your-tunnel-domain>/mcp`.